The self-hosted Agent Proxy for Claude Code offers two ways to block a host. The first is a request hook. The second is to remove every allowance: confirm that no Claude Tag bundle and no directly added connector or domain permits the host, and check wildcards too, since a wildcard entry can allow a host without naming it. Either method should be paired with the runner egress rule on your runners. Some hosts, such as the Anthropic hosts allowed by default, are reachable without a bundle.